To study a complete Claude Code mod, a plugin that changes how Claude Code looks and behaves, you can read one of Anthropic's samples along with the README explaining how it was built. No support comes with them; they are shared as they are. Because a sample runs with your permissions once loaded, listing its hooks (event handlers) and calls first shows you what it does. The samples are on GitHub in `anthropics/claude-code-playground`, under `claude-code/mods`.